**Exact spellings for test assertions on Claude API errors**

*Writing unit tests for my error classifier. I guessed values like `RateLimitError` and `"rate-limit"` for the SDK error's type field. Correct?*

Neither guess matches. `RateLimitError` is an exception class name, whereas the `.type` property on a Claude API SDK error returns the API's own error type string. Values you will see include:

- `"invalid_request_error"`, for a 400 with a bad request format or parameters
- `"authentication_error"`, for a 401 with an invalid or missing API key
- `"rate_limit_error"`, for a 429
- `"overloaded_error"`, for a 529 when the API is temporarily overloaded

Those four are examples, not the full set: `"billing_error"` and `"permission_error"` also exist. Give your classifier a fallback path and test that too.